**`inputSchema`, `outputSchema` and `structuredContent` in MCP**

`inputSchema` and `outputSchema` were loosened in the 2026-07-28 revision of the Model Context Protocol (MCP) specification so that they allow any JSON Schema 2020-12 keywords. `structuredContent` was loosened too, and may hold any JSON value. The change, SEP-2106, came with limits: it added requirements for `$ref` resolution and resource bounds for composition keywords.